**Worked example: a three-week rewrite in Claude Code**

Dana is on the Team plan and expects a rewrite to involve dozens of tasks over about three weeks. She shuts her laptop down each evening and wants progress to continue. She compares three Claude Code features.

Agent view comes first. It is a research preview, opened with `claude agents`, that shows background sessions on one screen so she can dispatch independent tasks, check status at a glance, and step in only when a session needs her. The sessions would report their results only to her. That would suit an afternoon with four unrelated fixes, but here she doesn't want to dispatch and track every session herself.

Next is a cloud scheduled task, which runs a session on a schedule in the cloud. It runs without her driving each step, but it solves a different problem from splitting work across agents. A background bash command is further off still, because it runs a single shell command without blocking the conversation and spawns no agent.

She chooses a project. A project is one ongoing conversation at claude.ai/code or in the desktop app, in public beta on Pro, Max, Ultra, Team, and Enterprise, so her plan qualifies. Claude starts parallel sessions called threads, gives each one the project's instructions, and shows her which threads need her. Threads run in the cloud, or on her computer through Remote Control when she asks for that.

Her situation matches all three conditions that projects are meant for: many tasks across days or weeks, work that should keep running with the machine off, and a preference for describing the work once.